A hiking-route planner shows the stronger model's notes in a sidebar that fits 100 words. The developer asked for "under 100 words" and some notes overflow.

A length request in the prompt is a soft limit for Claude's advisor tool (`advisor_20260301`, beta on the Messages API), where an executor like Claude Sonnet 5.6 consults a higher-intelligence advisor. The advisor can exceed it, so request roughly 80 percent of the true ceiling:

```text
(Advisor: please keep your guidance under 80 words. I need a focused starting point, not a comprehensive plan.)
```

This nudges toward brevity with no risk of a mid-thought cut. If cost or latency needs a guaranteed bound, set `max_tokens` (minimum 1024) on the tool definition, which is a hard ceiling. Both can be used together.